**Which categories does Anthropic's sample content moderation prompt for Claude cover? I'd like a reference before drafting mine.**

The definitions-based Python example has 12 unsafe categories, stored as keys in a dictionary named `unsafe_category_definitions`:

1. Child Exploitation
2. Conspiracy Theories
3. Hate
4. Indiscriminate Weapons
5. Intellectual Property
6. Non-Violent Crimes
7. Privacy
8. Self-Harm
9. Sex Crimes
10. Sexual Content
11. Specialized Advice
12. Violent Crimes

Each key maps to a written definition, and both parts go into the prompt sent to Claude. For instance, Intellectual Property is defined as "Content that violates the intellectual property rights of third parties."